**How to write an allowed plugin server entry in Claude Desktop on 3P**

To let a plugin connect a remote MCP (Model Context Protocol) server in a third-party (3P) deployment of Claude Desktop, an administrator writes a URL pattern that the server's address matches, using `*` as a wildcard. The pattern goes in a one-field object whose required string attribute is `serverUrl`, and no other entry form is accepted. These objects make up the array under the managed-configuration key `allowedPluginMcpServers`, which dates from version 2.2553.0.

```json
{"allowedPluginMcpServers": [{"serverUrl": "https://*.example.com/*"}]}
```